**Q: What does the feature-risk-assessment skill in claude-for-legal do?**

It writes a standalone risk assessment for one feature or one product area. The skill belongs to the Product Counsel plugin (`product-legal`) in Anthropic's claude-for-legal GitHub repository, alongside workflows such as launch review and marketing claims review. It comes into play when a launch review has found something that needs more than a line item.

The analysis is structured around four questions: what could go wrong, how likely it is, how bad it would be, and what mitigates it. Like every output of the plugin, the assessment is a draft for attorney review and not a legal conclusion, so a lawyer still reviews it, verifies it and decides.